**Q: My filled-in corporate-legal profile is still sitting under the plugin's old cache folder. My understanding is that the setup skill carries it over to the config location. True?**

That is true, under two conditions. The cold-start-interview skill in Anthropic's claude-for-legal repository has a migration step that looks at the old cache path:

```
~/.claude/plugins/cache/claude-for-legal/corporate-legal/*/CLAUDE.md
```

The file there must be populated, meaning it has no `[PLACEHOLDER]` markers, and there must be no such file at the config path. When both hold, Claude is told to copy the file to `~/.claude/plugins/config/claude-for-legal/corporate-legal/CLAUDE.md` and to tell you what was migrated.